# Decision Guide: Working With Skill Versions in the Claude Skills API

The Skills API on the Claude platform has four operations for the versions of a skill. In the paths below, `{skill_id}` stands for the skill and `{version}` for one of its versions. Start from what you need to do.

**You want to add a version to a skill.** Choose Create Skill Version, a POST request.

```http
POST /v1/skills/{skill_id}/versions
```

**You want to see the versions of a skill.** List Skill Versions uses the same path with GET.

```http
GET /v1/skills/{skill_id}/versions
```

**You want one particular version.** Get Skill Version is also a GET, with the version appended to the path.

```http
GET /v1/skills/{skill_id}/versions/{version}
```

**You want to remove one version.** Delete Skill Version keeps that longer path and switches the method to DELETE.

```http
DELETE /v1/skills/{skill_id}/versions/{version}
```

Creating and listing need only the skill in the path, while getting and deleting need both the skill and the version.

**You need to interpret the error code `skill_read_blocked_undecryptable`.** The Skills API defines this error with HTTP status 409. It signals that the workspace cannot currently decrypt the encryption key state under which a custom skill named in the request is stored. To recognize it, look at the error code and at the `details` field. That field holds a `SkillReadBlockedUndecryptableErrorDetails` object, which carries `error_code: "skill_read_blocked_undecryptable"`.